# Decision guide: which contract elements the claim-chart skill loads

The claim-chart skill belongs to the litigation-legal plugin in Anthropic's claude-for-legal GitHub repository. In civil mode it maps the elements of a cause of action against the evidence. For a breach of contract count, three questions decide which element list it offers.

**1. Is this a Delaware matter?** The skill's baseline has 4 elements: contract, performance, breach and damages (CACI 303). Its Delaware formulation has 3: contractual obligation, breach and damages, with causation folded into breach, per *VLIW Tech., LLC v. Hewlett-Packard Co.*, 840 A.2d 606 (Del. 2003). When the claim seeks specific performance, the skill says that Delaware adds a "5th element", which is no adequate remedy at law.

**2. Does the contract cover goods?** If it does, and the jurisdiction follows U.C.C. Article 2 (all 50 states except Louisiana, by the skill's description), Claude is told to load the U.C.C. breach elements: conforming tender, acceptance / rejection / revocation, cure, cover and seller's remedies. Claude presents these next to the common-law breach elements, and the user picks.

**3. Are the goods delivered in separate lots?** Multiple shipments or deliveries make U.C.C. § 2-612, on installment contracts, the default framing. The skill states that under § 2-612 "substantial impairment of the value of the installment" replaces the perfect-tender rule, and that aggregate breach requires "substantial impairment of the value of the whole contract." It treats this analysis as materially different from single-delivery breach under § 2-711 or common law.

Because the installment framing is a default, the chart carries a flag for the signer: "This is drafted as an installment contract under § 2-612 — confirm that characterization matches the contract's delivery structure."

Every output of the plugin is a draft for attorney review.